The systems librarian at a city library has an acquisitions agent that checks holdings and drafts purchase lists. She wants to tell it that each job has about 64,000 tokens, and she needs to know where in the request that figure belongs.

On the Claude API this is a task budget, an advisory token allowance for a whole agentic loop. It is an object named `task_budget` nested inside `output_config`:

```json
{
  "model": "claude-opus-5-6",
  "output_config": {
    "task_budget": {"type": "tokens", "total": 64000}
  }
}
```

Set `type` to `"tokens"`, which is its only value. Set `total` to the number of tokens Claude can spend across the loop, including thinking, tool calls, tool results and output. Because task budgets are in beta, the request must also include the beta header `task-budgets-2026-03-13`. In the Python SDK, that is `betas=["task-budgets-2026-03-13"]`.